`displayName`, labeled **Display name**, is the setting for renaming a managed MCP server (an administrator-deployed connector in Claude Desktop on 3P) for users of Claude Desktop 20.24353.0 or later. The administrator sets it in the server's entry and leaves `name` untouched, which lets users keep their sign-ins and their choices for the server's tools. Rules that refer to the server continue to use `name`, and earlier versions of Claude Desktop show `name`.